**Reading external key configs from the Claude API**

A caller who wants to see which external key configs its organization has sends `GET` to the collection path, which is the Claude API's List External Keys operation:

```
GET /v1/organizations/external_keys
```

When the ID of one config is already known, appending it to the path retrieves only that config, again within the caller's organization. That second call is Get External Key:

```
GET /v1/organizations/external_keys/{external_key_id}
```

Both belong to the beta organization endpoints.